Hannah was the first administrator of her agency's Claude for Government tenant. She can open the admin portal and change settings, but she can't use Claude itself. She put herself in a synced directory group that a rule sends to the headquarters organization, and nothing changed.

Her account is in no organization. A tenant's first administrator starts that way, able to use the admin portal but not Claude, and so does an administrator added by email address. A provisioning rule, which places people according to directory groups synced over SCIM, doesn't place an account that is in no organization.

Hannah has two routes. She can contact Anthropic to place her. Or she can add a sign-in rule for her email domain, sign out and back in, and then remove it, knowing that it applies to everyone on that domain who signs in while it exists.